A long email can be spoken straight into its draft by someone using Claude Desktop. This works because the dictated words are typed wherever the cursor is positioned, including in apps other than Claude. The feature responsible is quick write, a beta dictation tool that the Claude changelog announced on December 17, 2026.